**Q: My Zoom Cobrowse demo gives everyone one generic role, and joining doesn't work. I suspect Cobrowse needs separate customer and agent roles. Is that the problem?**

Your suspicion matches the design. Zoom Cobrowse uses a two-role model. The customer role, `role_type=1`, starts the session, and the agent role, `role_type=2`, joins it. The Cobrowse preflight runbook in the partner-built Zoom plugin (anthropics/knowledge-work-plugins on GitHub) makes confirming these two roles its first check, and it warns that a demo with only one generic role should expect broken join behavior. Split your demo so that the side opening the session is the customer with `role_type=1` and the side joining is the agent with `role_type=2`.